**Before I ship to Claude Sonnet 5.6, is there a short list of request rules I can put in our code review template?**

Five checks cover it. A Messages API request to `claude-sonnet-5-6` that fails any one of them can come back as a 400 error:

- **Thinking:** the `thinking` field is either absent or has the type `"adaptive"`, the mode in which the model decides when and how much to think.
- **History:** if the request returns thinking blocks to the model, all content ahead of those blocks is unchanged.
- **Tool choice:** the value is `auto` or `none`, never `any` or `tool`.
- **Sampling:** `temperature`, `top_p` and `top_k` are all left out.
- **Prefill:** the last item in `messages` is not a prefilled assistant turn, meaning a partly written reply for the model to continue.